**Q: My agent has reached a good point in a conversation, and I want to try two different approaches from there. Do I have to replay everything from scratch? I use the Claude Agent SDK for TypeScript.**

No, session forking covers this case. Version 0.1.0 of the Claude Agent SDK for TypeScript added the `forkSession` option, which you use when resuming a session. It branches the conversation so that you can explore different approaches from the same starting point.

A function with the same name came later. Version 0.2.76 added `forkSession(sessionId, opts?)` for branching conversations from a point. When you read example code, check which one it uses: the option from 0.1.0 or the function from 0.2.76.